An integration engineer wiring a demand prediction into the ordering step is tempted to pass along only the quantity. The `forecasting` skill in the StockPilot workshop (Code with Claude 2026, W5) says to feed `{forecast_qty, confidence, flags}` into the reorder-policy skill and not to drop confidence or flags, since they are part of the contract. If `confidence < 0.6`, reorder-policy escalates instead of auto-ordering. In the skill's worked example, "Reorder SKU-0091 for next month's promo" goes to the forecaster subagent, which returns:

```json
{"forecast_qty": 2100, "confidence": 0.41, "method": "baseline_mean_no_comparable_promo", "flags": ["promo_uplift_uncertain"]}
```

Because 0.41 is below 0.6, no purchase order is created. The agent escalates via notify-templates with the flags, recommends ~2,100 as a baseline, and notes that promo uplift could be 2-3× and needs a human call.